**Message times and config paths for Claude Code in VS Code**

Seeing when each prompt and response occurred is optional for Claude Code users in VS Code: version 2.1.284 can place a time above every one and insert a date line at each change of day. The feature starts disabled and is controlled by "Claude Code: Show Message Timestamps". An absolute path also became a requirement in that version for one variable. Unless its value is absolute, `CLAUDE_CONFIG_DIR` in `claudeCode.environmentVariables` is not applied.